The `getPrevious()` method of `Anthropic\Core\Exceptions\APIConnectionException` returns the underlying exception behind a failed or timed-out connection in the Anthropic PHP SDK. When no underlying exception exists, the return value is `null`, so code should allow for that case.

```php
use Anthropic\Core\Exceptions\APIConnectionException;
use Anthropic\Messages\Model;

try {
    $message = $client->messages->create(
        maxTokens: 1024,
        messages: [['role' => 'user', 'content' => 'Hello, Claude']],
        model: Model::CLAUDE_OPUS_5_6,
    );
} catch (APIConnectionException $e) {
    echo $e->getPrevious()?->getMessage();
}
```

The null-safe operator keeps this Claude API error handler from failing on `null`.